**Auto-compact in Claude Code**

Auto-compact is Claude Code's automatic compaction of the conversation. It is on by default and normally prevents `Prompt is too long`, the error shown when the conversation plus attached files exceeds the model's context window. It can be turned off in `/config` or with `DISABLE_AUTO_COMPACT`. If you did either and now see the error, turn auto-compact back on. If you prefer to leave it off, run `/compact` yourself before the window fills.